# Design note: a user profile client for AWS and Google Cloud

**Purpose.** Our platform resells Claude access to companies and runs deployments on both Claude Platform on AWS and Google Cloud (Anthropic managed). We represent each company as a user profile, a `BetaUserProfile` object with `"type": "user_profile"`. A profile records an entity that a platform serves through the API; an end-user of a product would qualify just as a reseller's customer does.

**Attribution.** The request layer sends a profile's `id` in the `anthropic-user-profile-id` header. Messages, Message Batches and token counting requests can all carry this header, which attributes the request to the profile's entity.

**Updates.** Profile edits go through the beta Update User Profile endpoint. The client builds one JSON body and hands it to a transport specific to each cloud.

*AWS transport.* The URL depends on the region:

```
https://aws-external-anthropic.$AWS_REGION.api.aws/v1/user_profiles/$USER_PROFILE_ID
```

Requests are signed with SigV4 and carry three additional headers. In curl:

```bash
--aws-sigv4 "aws:amz:$AWS_REGION:aws-external-anthropic" \
--user "$AWS_ACCESS_KEY_ID:$AWS_SECRET_ACCESS_KEY" \
-H "x-amz-security-token: $AWS_SESSION_TOKEN" \
-H "anthropic-workspace-id: $ANTHROPIC_AWS_WORKSPACE_ID" \
-H 'anthropic-version: 2026-10-21'
```

*Google Cloud transport.* The URL embeds the project and the `global` location:

```
https://claude.googleapis.com/v1/projects/$ANTHROPIC_GOOGLE_CLOUD_PROJECT/locations/global/claudeOrganization/invoke/v1/user_profiles/$USER_PROFILE_ID
```

Authentication is a bearer token printed by `gcloud` from application-default credentials:

```bash
-H "Authorization: Bearer $(gcloud auth application-default print-access-token)" \
-H 'anthropic-version: 2026-10-21'
```

**Configuration.** The AWS transport needs a region, an access key pair, a session token and a workspace ID. The Google Cloud transport needs a project and working `gcloud` credentials. Both send `Content-Type: application/json`.